A community theater uses a vendor's Claude-powered rehearsal-planning tool, and a volunteer is setting up the theater's own AWS bucket for it. He picked a bucket name last week and now prefers a shorter one. He also wonders who confirms that the setup works.

With Enterprise Frontier Safeguards (EFS), the vendor registers a customer-held Amazon S3 bucket like this one. Before deploying the CloudFormation template, the volunteer gives the vendor three things: the AWS account's ID, the bucket's name and the AWS region. The `BucketName` parameter has to be the name that he gave the vendor.

Once the deploy finishes, he tells the vendor so. The vendor, not the theater, presses "Test setup". Wherever the template file mentions the Claude Console or sends the reader to Anthropic, the volunteer turns to the vendor instead.